A developer at a nonprofit has a bot capturing Zoom volunteer briefings. Starting works, and now she has to write the shutdown. Should she turn off capture first, or detach from the sound and picture first?

The Meeting SDK Bot (Linux) guide, in the partner-built Zoom plugin in anthropics/knowledge-work-plugins, shows the order in its `RecordingSession::stop()` sample. Because the guide treats raw recording as a capability switch plus media subscriptions, stopping covers both parts. The bot first calls `unSubscribe()` on the audio helper and on the video renderer, each only if it exists. It then calls `StopRawRecording()` on the meeting recording controller:

```cpp
void stop(IMeetingService* meetingService) {
    if (audioHelper) {
        audioHelper->unSubscribe();
    }
    if (videoRenderer) {
        videoRenderer->unSubscribe();
    }

    auto* recordCtrl = meetingService->GetMeetingRecordingController();
    if (recordCtrl) {
        recordCtrl->StopRawRecording();
    }
}
```

Both members start as `nullptr`, so the checks skip any that were never set. The controller is also checked before use.